Users of Claude Platform on AWS reach the Claude Console by way of AWS IAM federation, and each Console user is created just-in-time at the first sign-in. The route begins on the AWS Console service page: pick **Developer** or **Admin**, click **Sign in**, and the AWS Console sends you to `platform.claude.com` after issuing a JWT. Before doing this, assume an IAM role that holds the `aws-external-anthropic:AssumeConsole` permission.